A workspace admin at a manufacturer wants to trial Claude's access to HubSpot with just the regional sales team. His plan is to save the connection now and decide later which channels should have it, assuming it starts switched off everywhere.

In Claude Tag, that assumption is wrong for a first credential. The first credential added for a service such as HubSpot from the **Claude's connectors** tab is on in every workspace and channel as soon as it is saved. Claude could then pull pipeline, deal, and contact state well beyond the sales team's channel.

The order of steps therefore matters. He can open **Organization settings > Claude Tag > Claude's connectors**, click **Add**, select **HubSpot**, and fill in the form. Because he wants narrower reach, he should look into where a new connector applies before he clicks **Connect**, since that click saves the connector.